**Q: I'm new to this. How does Claude actually open one of my OneNote pages through the Microsoft 365 connector that runs locally?**

It takes two steps in the local Microsoft 365 connector for Claude Desktop. First Claude browses: `onenote_list_notebooks` lists your OneNote notebooks along with their sections, and `onenote_list_pages` lists the pages of a section. Both need the `Notes.Read` or `Notes.Read.All` scope, which aren't in the standard read set and require Claude Desktop 19.9903.0 or later. An administrator grants admin consent for the scope in Microsoft Entra, then lists it in the connector's `scope` field. Then Claude fetches the page with `read_resource`, the general tool for retrieving one specific item, whether a message, an event, a file, or a OneNote page.